**Athena Intelligence: An Overview**

Athena Intelligence is a startup, founded and led by CEO Brendon Geils, that combines an AI-native workspace with an autonomous agent. The product takes on the repetitive, time-intensive parts of knowledge work. Its customers include Fortune 500 enterprises, law firms, financial services organizations, healthcare systems and government agencies.

Anthropic's case study on the company describes a set of problems that Athena's customers in regulated industries have in common. Analysts spend the bulk of their time on repetitive, low-value tasks rather than on strategic analysis. Enterprise data sits in dozens of systems, and pulling it together takes enormous manual effort. The data is also rarely clean, because poorly documented systems, legacy formats and conflicting sources are the norm. On top of this, regulated industries require accuracy, transparency and auditability at every step.

Claude is the model that Athena chose for this work. According to the case study, Claude powers the vast majority of the autonomous work on the platform and acts as the core intelligence layer across every major Athena workflow.

The case study reports results in speed and in volume. With Claude, Athena brings enterprise workflows to production in 4–8 weeks, whereas the industry standard for traditional enterprise AI deployments is given as 6–12 months. Multi-step analyst workflows shrink from days to hours. Taken together, Athena's customers run more than 10,000 autonomous workflows each week, and over 100,000 assets, such as email, pptx, xlsx and docx files, are created or edited across customers every month.